Moving a Model Context Protocol (MCP) SDK to a higher support tier begins with its own maintainers, who compare it with the tier criteria and then file a request backed by evidence. A two-week community review follows, and after it comes validation through automated conformance testing and GitHub statistics on issues. The final tier assignment rests with the MCP maintainers. SEP-1730 (created 2025-10-29), a historical record of the accepted design, calls this five-step sequence the tier advancement process.